**Claude Desktop 20.24353.0 and SSH hosts that turn the sandbox off**

In Claude Desktop 20.24353.0 or later, an SSH host whose Claude Code managed settings turn the sandbox off shows none of the sandbox status messages and no **Sandbox** row in `/status`. The OpenTelemetry collector still receives the event, with the `reason` `overridden`. Set `parentSettingsBehavior` to `"merge"` in those same settings. Without it, they replace the whole Claude Desktop policy, and the session can still show the separate policy message.